For knowledge that is reliable through October 2026, two Claude models fit. Both provide 1M tokens of context and up to 128K tokens of synchronous Messages API output, both keep adaptive thinking (where the model decides how much to think) always on, and both default the effort parameter to `medium` on the Claude API. At $2 input / $10 output per million tokens the model is Claude Sonnet 5.6, and at $4 / $20 it is Claude Opus 5.6.